**How `--defer-shutdown-max-min` handles the first signal**

`--defer-shutdown-max-min` changes how a Claude Code self-hosted runner reacts to the first `SIGTERM` or `SIGINT`. The runner stops taking new work, yet it continues to serve the sessions already on it. It also keeps polling, so the control plane does not requeue those sessions to another runner. The flag is available from Claude Code v2.1.238. Runners are part of self-hosted environments, which run Claude Code cloud sessions inside your network and are in public beta on Team and Enterprise plans.